In Anthropic's Small Business plugin, the build-agent skill's gotchas file warns against gating every step, meaning pausing for the owner's approval before each action. Its reasoning is that a skill that asks nine times is slower than doing the task manually, so the owner stops running it and cannot articulate why. The recommendation is to gate the sends and the ambiguous judgment calls and let reading, matching, computing and drafting run. The file sums it up as "One gate, at the consequential moment."